**Organization-wide or channel-level permission?**

*Q: Someone added a Claude Code agent proxy credential, and I'm curious whether they can manage Claude Tag across our whole organization or were cleared just for that Slack channel. Does the compliance event say?*

Yes, as long as the optional `authorization_basis` object is present on the `ccr_agent_proxy_credential_created` activity from the Compliance API's `GET /v1/compliance/activities`. That object describes how the actor was authorized, and its boolean `via_full_manage` answers your question.

True means the actor held the organization-wide Claude Tag management permission. False means the actor was authorized for the Slack channel in `slack_channel_id` instead, in one of two ways: through the per-channel `claude_tag_channel:manage` permission, or, when `via_account_assignment` is true, through a direct channel-manager assignment.